"Nothing is kept, since it's a new deployment," writes the developer of a podcast show-notes generator in his design notes. He has just set up Claude in Microsoft Foundry and never asked anyone about retention.

The note rests on a wrong default. Legacy zero data retention (Legacy ZDR), one of Anthropic's data handling arrangements, is off on Foundry unless Anthropic has enabled it for the Azure subscription in question.

If his company wants it, the route is a request to either the Anthropic account team or the Microsoft seller. It's open to eligible customers and subject to Anthropic's approval. The hosting choice doesn't block it: Legacy ZDR is available under both Hosted on Azure and Hosted on Anthropic.

Approval wouldn't make "nothing is kept" a safe sentence either. Legacy ZDR covers only the features marked eligible, it has exclusions, and Anthropic can retain certain data under any arrangement.